**Having your own MCP server fetch pages for Claude**

To make your own server retrieve each page that Claude reads through Web Fetch in Claude Desktop on third-party (3P), build an MCP tool that accepts an `https` address in an argument called `url` and responds with the page as text. Then point Web Fetch at that tool, using the name the server lists, in the server's `managedMcpServers` entry, whether remote or local. Be aware that older app versions either disregard this setting or switch Web Fetch off. The key is `replacesBuiltinTools`; for a tool named `fetch_page`:

```json
"replacesBuiltinTools": { "WebFetch": "fetch_page" }
```